**A click request with no coordinates**

`None` in place of a position tells a Python desktop driver to click wherever the cursor already is; otherwise `input.coordinate` is an `[x, y]` pair. Any modifier to hold, like `"shift"`, arrives in `input.text`. Nothing needs returning, as Claude reads "Clicked." The sibling methods in the Claude SDK's beta computer toolset are simple too: `type` enters `input.text`, while `key` presses it `input.repeat or 1` times. The clicking method is `left_click`:

```python
def left_click(
    self, context: BetaToolsetCallContext, input: BetaComputerLeftClickInput
) -> None:
    self.display.click(input.coordinate, input.text)  # your own desktop wrapper
```